A wipe script at a karaoke-venue chain clears every version in one folder and is refused in the next. The bucket served a Claude-based event-booking bot that the chain is shutting down.

The refusal comes from the bucket policy that the Enterprise Frontier Safeguards (EFS) Terraform file puts on a customer-held Amazon S3 bucket:

```hcl
{
  Sid       = "NobodyHardDeletesSlabVersions"
  Effect    = "Deny"
  Principal = "*"
  Action    = "s3:DeleteObjectVersion"
  Resource  = ["${local.bucket_arn}/slab/*", "${local.bucket_arn}/safeguards-data/slab/*"]
},
```

While this statement stands, no request can permanently delete a version under `slab/` or `safeguards-data/slab/`. It does not list `media/`, which is why the script succeeded there. The bucket's lifecycle rules still remove `slab/` versions despite the deny.

To empty the bucket, the chain removes `NobodyHardDeletesSlabVersions` first and then reruns the script. Before ending Anthropic's access, it should read "Stop using your bucket" in Anthropic's documentation.